Tomás cut a block of inline hook configuration out of his Claude Code plugin's `plugin.json` manifest, pasted it unchanged into a new file, and pointed the manifest's `hooks` key at that file. Now the file won't load.

The cause is a missing wrapper. An event map pairs hook events such as `PreToolUse` with their handlers. Written inline in `plugin.json`, the hooks object is the event map itself, with nothing around it. A hooks file follows a different rule: it must wrap the event map in a top-level `"hooks"` key, as `hooks/hooks.json` does, and a file holding only the bare map fails to load. The corrected file looks like this:

```json
{
  "hooks": {
    "PreToolUse": [
      {
        "matcher": "Bash",
        "hooks": [
          { "type": "command", "command": "\"${CLAUDE_PLUGIN_ROOT}\"/scripts/check-command.sh" }
        ]
      }
    ]
  }
}
```

Moving the configuration back inline means dropping that outer key again.